Customers of an online bookshop complain that search results are slow, and the database engineer has traced the delay to one query that takes about two seconds. He is about to ask Claude Code, Anthropic's agentic coding tool, for help, and his first instinct is to type "make it faster."

Anthropic's guide "How to scale agentic coding across your engineering organization" recommends specific technical language in place of vague terms, and it uses this very phrase as the weaker option. The stronger wording it gives is:

```
Optimize the database query to reduce response time from 2 seconds to under 500ms
```

The second version names what to change (the database query), the measure (response time), the current figure (2 seconds) and the target (under 500ms). "Make it faster" supplies none of these, which is why the guide says the specific prompt beats it.